**Q: I assumed that once the right contractor test is identified, applying it is mechanical. Isn't that how Anthropic's worker-classification skill treats it?**

No. The worker-classification skill in the claude-for-legal employment-legal plugin says that some prongs (individual elements) of some tests are heavily contested in case law and sensitive to the facts. In its words, "The fact that a test is stated does not mean its application to these facts is settled." Claude is therefore instructed to identify contested prongs explicitly and not paper over them. Two kinds get flagged in particular: prongs that require attorney judgment, and prongs that have generated recent litigation in the jurisdiction where the work will be performed.